**Q: "API Error: 401 Invalid authentication credentials" in Claude Code. Where do I start?**

Run `/status` first. It shows which credential Claude Code is using, and that can be either your saved login or an approved `ANTHROPIC_API_KEY`. The fix depends on the answer.

With an active API key, shown as an `API key` row that isn't marked as not in use, `/login` doesn't replace the credential. You would rotate the key in the Claude Console or unset the variable. When `/status` lists only your login, run `/login` once, because a fresh login replaces a revoked credential. The error text begins with `Please run /login` in both cases, so `/status` is what tells them apart.